Most of Arjun's Claude use happens on his Android phone between deliveries for his catering business. He reads the summary of his activity there and now wants to download a copy of his account data with those summaries in it.

The summaries are Claude monthly recaps, which Free, Pro, Max, and Ultra users can view on the web, Claude Desktop, and Claude for iOS and Android. For the download, Arjun needs the Claude data export, which can be done on the web or in Claude Desktop, so he should open the same account in one of those. Each account's recap covers that account only. His saved recaps are included in the export, apart from those he deleted and certain ones the app hides, such as a recap replaced by a newer one for the same months.